A product designer at a furniture retailer proposes a shortcut: after the assistant drafts a price cut, it could offer the operator a chip reading "Approve" inside the conversation.

The reference merchant agent in Anthropic's anthropics/commerce-agents repository rules this out when host approval is in force. Under host approval, its prompt says that no chip approves or applies a change. Host approval is the `require_host_approval` setting, which defaults to `True`: `apply_change` succeeds only for an id in `MerchantSessionState.approved_change_ids`, and only host code writes to that. Showing the preview card marks nothing approved, and an approval typed into the chat sets nothing either. The designer's approve control therefore belongs on a host surface, such as the example portal's `/changes/{change_id}/apply` route, with the real surface named in `approval_surface`.